List Service Account Workspace Members is a GET endpoint in the Claude API's beta organization API that lists the service accounts that are members of a workspace. Its only path parameter is `{workspace_id}`:

```
GET /v1/organizations/workspaces/{workspace_id}/service_accounts
```

Callers must authenticate with an OAuth access token that has the `org:admin` scope, obtained from `ant auth login --scope org:admin` or a workload identity federation rule. The endpoint does not accept Admin API keys.